`MEDIA_RESOLUTION` is the Zoom RTMS enum for media resolution, with values numbered from 1 to 4. As the RTMS data types reference in the Zoom plugin for Claude (anthropics/knowledge-work-plugins) lists them, `SD` is the only entry with two possible pixel sizes, and each of the other three has one:

```
1  SD   854x480 or 640x360
2  HD   1280x720
3  FHD  1920x1080
4  QHD  2560x1440
```